A curriculum developer adapting Anthropic's `k12-lesson-differentiation` skill wonders how Claude should format a document with an ambiguous title such as "notes". It could be flowing text or a fixed layout, and the title doesn't settle it.

The skill's `rendering/claude-artifact.md` file gives the rule: "Go by what the document needs, not what it's called." Each document in `differentiation.json` becomes either a Claude Doc or Design pages on the lesson's one Design canvas. A Claude Doc is the choice when exact format and style don't matter to the reader, as with a plan an adult reads. Design pages are the choice as soon as element placement, spacing, font size or blank space matter, or when the document must print exactly as laid out, as with a worksheet students write on. If Claude is uncertain, the skill tells it to go with Design pages.